`parent_tool_use_id` on `SDKPartialAssistantMessage`, the TypeScript Agent SDK's streaming partial message (sent when `includePartialMessages` is true), is declared as `string | null` but always holds `null`. The reason is that stream events are emitted for the main session only. Subagent attribution has to come from elsewhere: complete messages carry both `agent_id` and `parent_tool_use_id`, and enabling `forwardSubagentText` delivers subagent text and thinking as complete messages.

```typescript
// Field of SDKPartialAssistantMessage
parent_tool_use_id: string | null; // always null on stream events
```